A freelancer is setting up a Zoom app for a client who wants playlists created automatically. He hopes to request one broad access grant covering everything related to video and move on to the code.

The Video Management reference in the Zoom plugin, a partner-built Claude plugin in Anthropic's knowledge-work-plugins repository, says to look up scopes per operation. Scopes are the named grants of access that an app needs. The reference notes that Zoom defines scope names per operation and frequently uses granular ones. Its instruction reads: "Check the API Hub operation page for the exact scopes before implementation." The inventory's tables show methods, paths, summaries and operation IDs, and have no scope column. The freelancer therefore lists the Zoom Video Management API operations he will call, such as `createPlaylist`, and looks each one up on Zoom API Hub before writing the integration.